A farm that runs on AGRI, the cloud farm-management platform, can have Claude manage its operations from inside that system. The areas covered are labor tasks, harvest, irrigation, inventory, purchasing and cost reports, and Claude acts directly in the user's own AGRI environment. The Claude marketplace connector that makes this possible, for users who hold an AGRI account, is named agri-mcp.tcit.cl.